# Troubleshooting: request behavior on an old Anthropic C# SDK version

These entries apply to C# applications that call the Claude API with a late-2025 version of the Anthropic C# SDK. In each case, start by comparing the installed version with the release that added the feature.

**Requests arrive at a proxy without the expected headers.** Version 10.0.1 (2025-11-18) began sending these request headers:

- `User-Agent`
- `X-Stainless-Arch`
- `X-Stainless-Lang`
- `X-Stainless-OS`
- `X-Stainless-Package-Version`
- `X-Stainless-Runtime`
- `X-Stainless-Runtime-Version`
- `X-Stainless-Timeout`

A further header, `x-stainless-retry-count`, was listed as an addition in 12.0.0 (2025-12-10).

**Failed requests are never tried again.** Retry support was added in 10.0.1.

**A call can't be cancelled.** Cancellation tokens, the .NET mechanism for asking an operation to stop, were also supported starting with 10.0.1.

**No method exists to download a file or read a response as a stream.** Both the file download method and `HttpResponse.ReadAsStream` came in 10.0.1, along with per-resource headers.

**A request timeout can't be set on 0.1.0.** Timeouts came one release later, in 0.2.0 (2025-11-05). That version also introduced a response validation option, support for modifying options, and a way to clear thinking in context management.

**Code stops working after the move from 0.1.0 to 0.2.0 or later.** Version 0.2.0 made the SDK's models immutable, so they can't be changed once they are built. This was a breaking change, and code that modified model objects has to be reworked.